Of 63 "technically correct" solutions, 50 answered the wrong interpretation of their problem, according to the Aletheia case study as cited by Anthropic's math-olympiad skill (repository anthropics/claude-plugins-official). The skill adds that an easy reading is often a trap in olympiad problems. Its remedy is to write down 2-3 possible readings, test each for triviality, treat the hard one as almost certainly intended when easy and hard readings coexist, and declare the chosen interpretation with a reason. That routine is the interpretation check, the first step of the skill's workflow.